Namespaces in the Anthropic C# SDK for the Claude API divide the Messages types into two families. `Anthropic.Models.Messages` contains the non-beta request and response types, and `Anthropic.Models.Beta.Messages` contains their beta-endpoint equivalents. Each family is tied to a client path, meaning the chain of properties on the client through which a call is made. Non-beta types go to `client.Messages.*`, and beta types go to `client.Beta.Messages.*`.

```csharp
// for calls through client.Messages.*
using Anthropic.Models.Messages;
```

```csharp
// for calls through client.Beta.Messages.*
using Anthropic.Models.Beta.Messages;
```